**How to check a change to the Anthropic Terraform provider before opening a pull request**

These steps follow the compatibility criteria in REVIEW.md of anthropics/terraform-provider-anthropic.

1. **List the paths touched.** A change confined to `docs/`, `examples/`, tests, CI, `tools/`, `scripts/`, message wording or debug logs is not breaking. The `docs/` directory is rendered from the schema descriptions by `scripts/generate-docs`.
2. **Confirm old configurations stay valid.** Deprecate a resource type, data source, argument or attribute instead of removing or renaming it. Look for optional made required, a new required one, a value newly required to be known at plan time, and a referenced computed or data source attribute removed, retyped or made unreadable. Type and shape changes count too: string to number, list to set, one object to a list, attribute `x = {}` to block `x {}`.
3. **Confirm old state decodes.** The next plan decodes every stored value against the new schema. Retyping or reshaping an attribute without both a schema `Version` bump and a `StateUpgrader` can fail for every existing resource or yield something else. A raised `Version` needs an upgrader from every earlier version, or the decode fails outright. An upgrader that drops or reinterprets a value corrupts state quietly.
4. **Consider indirect readers.** Root outputs and their `terraform_remote_state` consumers read stored values, so a rename or retype breaks configurations with no mention of the resource.
5. **Check requirements.** REVIEW.md counts the minimum Terraform version or plugin protocol in `terraform-registry-manifest.json`, the registry address, the release build's platforms, and a dependency bump that changes behaviour on the wire.
6. **Expect nits for mild cases.** Examples are `UseStateForUnknown` dropped from a computed attribute and a new default that makes every resource plan one update.